**Surely every `ant` flag expands `@path`?**

*It worked inside `--message`, so I've been treating it as universal in the Anthropic CLI and planned on `--system "@./prompt.txt"` for a new agent.*

It isn't universal. On plain scalar flags `@path` is unreliable: `--system` on `ant beta:agents` and `--content` on `ant beta:memory-stores:memories` send the path as written. Your agent's system prompt would be the literal string.

Set such a field in a stdin body instead. The body merges with flags, so the rest can remain on the command line:

```sh
ant beta:agents create --name "Researcher" --model '{id: claude-sonnet-5-6}' <<'YAML'
system: "@./prompts/researcher.txt"
YAML
```

`--message` behaved as you saw because it takes a structured value, where `@` references are expanded.